**"Web search is not enabled": did I write the tool wrong?**

*I've rewritten my `tools` entry three times. The Claude Messages API keeps answering with a 400 `invalid_request_error` that says web search is not enabled.*

Editing the tool definition won't fix this one. That message means an administrator has disabled web search for your organization in the Claude Console, at platform.claude.com/settings/capabilities. Web search is on unless someone turns it off there, so ask your administrator about that setting.

Note where the failure lands. The whole request fails with the 400, so you won't find an error code inside a `web_search_tool_result` block, the block that carries search results. Handle this case where you catch request-level errors.